A data scientist who rarely touches infrastructure would like a guided walk through a sandbox setup, with a way to tell at each stage whether things went right. The OpenShell demo in `anthropics/claude-quickstarts`, which runs Claude Managed Agents sessions in NVIDIA OpenShell sandboxes on her own hardware, supports that through Claude Code. With OpenShell installed, she runs:

```sh
cd managed-agents/self-hosted-sandboxes/openshell
claude "help me set up and run this self-hosted sandbox demo"
```

Claude Code reads the demo's `setup-skill.md` and walks her through it. That file has ten steps, from the host check to a policy for her own agent, and each step lists the output to expect. It also holds a table of where OpenShell documents every policy field.